The "Frontmatter Options Reference" in `example-command.md`, part of example-plugin in anthropics/claude-plugins-official, lists four fields that Claude Code plugin slash commands support: `description`, `argument-hint`, `allowed-tools` and `model`. Frontmatter is the settings block set off by `---` lines at the start of the command file. The example command sets three of the four fields and leaves out `model`:

```yaml
---
description: An example slash command that demonstrates command frontmatter options (legacy format)
argument-hint: <required-arg> [optional-arg]
allowed-tools: [Read, Glob, Grep, Bash]
---
```